**Troubleshooting: 400 error after reinserting turns behind a compaction summary**

*Setting.* An application uses threshold compaction, the beta Claude Messages API feature enabled by the `compact_20260112` edit. It pauses after compaction, replaces the history with the `compaction` block (the API's summary), and adds the most recent messages back after it.

*Symptom.* The request that continues the conversation returns a 400 error.

*One possible cause.* The reinserted assistant turn still contains thinking blocks. Claude wrote them while the complete history was present. On models with preserved thinking, such blocks go through a prefix check, and they fail it once a summary stands where that history used to be. A failed check can produce a 400 error.

*Fix A: strip the blocks in your code.* Filter `thinking` and `redacted_thinking` blocks out of the kept assistant turn. In Python, for one assistant `message`:

```python
kept = [
    block
    for block in message["content"]
    if block.type not in ("thinking", "redacted_thinking")
]
```

If `kept` is empty, leave that turn out.

*Fix B: let the API drop them.* Set `prefix_mismatch_behavior` to `"drop_block"` in your thinking block binding settings, and send the `thinking-binding-controls-2026-08-01` beta header. The field name varies by SDK language:

| SDK language | Field name |
|---|---|
| Java, PHP | `prefixMismatchBehavior` |
| C#, Go | `PrefixMismatchBehavior` |

*Restriction on Fix B.* Claude Sonnet 5.5 and Claude Haiku 5.5 support this approach only when the request uses `thinking: {"type": "adaptive"}`. Under any other thinking setting on those two models, use Fix A and remove the blocks yourself.